**Zero hits on a replacement request**

*Hi, first time building with Claude's file editing tool! Sometimes the string Claude asks me to replace isn't in the file at all. My code does nothing and reports success. Is that okay?*

Report it as an error instead. The Claude API text editor tool (`str_replace_based_edit_tool`) has a `str_replace` command that needs its `old_str` value to match text in the file exactly. If nothing matches, your application should answer with a `tool_result` block, the reply to Claude's tool call, flagged `"is_error": true`:

```json
{
  "role": "user",
  "content": [
    {
      "type": "tool_result",
      "tool_use_id": "toolu_01A09q90qw90lq917835lq9",
      "content": "Error: No match found for replacement. Please check your text and try again.",
      "is_error": true
    }
  ]
}
```

The wording states what went wrong and asks Claude to check its text and retry.